`suspended` is one of the region statuses of the `cmek` (customer-managed encryption key) control in the Claude API's beta Google-managed data controls for Claude on Google Cloud's Agent Platform. It means that Anthropic has withdrawn or paused its approval of customer-managed keys for the user profile. As a result, the region does not apply the control. The status object is `BetaGoogleManagedCMEKRegionSuspended`.